Back from two weeks of leave, a product marketer needs to know what colleagues said about the launch presentation while he was away, and he expects to spend the morning scrolling through email and chat. Rockhopper MCP, a listing in the Claude marketplace that links governed files to an AI assistant, offers another route for catching up on discussion. Users can read, reply to and resolve comment threads on a file in one place instead of hunting through email and chat. The comment tools it lists are `get_file_comments`, `add_comment`, `reply_to_comment` and `resolve_comment`. This applies to files enrolled in a Rockhopper workspace, so the presentation has to be among them for its threads to be available.